# Decision guide: choosing the output form in Claude for Manufacturing

The artifact style guide of the Claude for Manufacturing plugin (`shared/artifact-style.md`) tells a skill how to pick the form of its output. An artifact here is an HTML page in the plugin's shared style, the "house look". The rules can be read as four questions.

**1. Is the answer a single number or one line?**
Skip the page. The chat reply is the deliverable, and the guide calls a page wrapped around one sentence noise.

**2. Is the output a controlled document?**
An NCR (nonconformance report), an 8D, a quote, a supplier RFQ package and a trade study memo all belong in the plant's own template. Each has a plant-specific or customer-specific shape, captured during the `onboarding` skill. The guide says never to restyle such a document into the house look. A quality manager's 8D, for instance, goes to a customer against a contractual format, so house styling would be wrong.

**3. Is the output a dataset?**
Deliver an XLSX workbook with a tab per entity, because a dataset is meant to be filtered, pivoted and checked.

**4. Is it a report, dashboard or ranked analysis?**
Build an HTML artifact. Of the three kinds of output, this is the only one that becomes an artifact. The test is whether the user will refer back to the result, print it, take it into a meeting or hand it to someone else. A data quality report, a morning production report, a ranked diagnosis and a scored comparison all pass.

When a page is built, the skill still gives the short answer in chat. The artifact adds the full picture and never replaces that reply.